**How an outdated tunnel release could pass verification**

An engineer who picks a digest by browsing the registry may end up with an old Claude Enterprise MCP tunnel release that still verifies cleanly. Signature checks accept earlier signed releases, so passing them doesn't prove a release is current. The safeguard is where the values come from: the chart version and three `sha256:` digests (chart, gateway, client) should be read from the MCP tunnel releases page and then reused unchanged through the rest of the install.